# Browser Automation and Computer Use Compared

Anthropic's claude-quickstarts repository contains both a computer use demo and a Browser Automation Demo (`browser-use-demo`). Computer use provides general desktop control for any application. The browser demo focuses exclusively on browser-based tasks and is optimized for the web, with DOM-aware features such as element targeting, page reading and form manipulation. The two share many capabilities, but the browser demo adds web-specific actions and can target an element by reference (`ref`, an identifier for a page element) rather than only by coordinates.

| Group | Actions in the browser demo | In computer use? |
|---|---|---|
| Web-specific | `navigate`, `read_page`, `get_page_text`, `find`, `form_input`, `scroll_to`, `execute_js` | Not available |
| Mouse | `left_click`, `right_click`, `middle_click`, `double_click`, `triple_click`, `hover`, `left_click_drag`, `left_mouse_down`, `left_mouse_up` | Shared |
| Keyboard | `type`, `key`, `hold_key` | Shared |
| Other | `screenshot`, `scroll`, `zoom`, `wait` | Shared |

Shared actions work much like their computer use counterparts. The key difference is that the browser demo's mouse actions accept either a `ref` or a `coordinate`. Among them, `hover` moves the cursor without clicking, for tooltips and dropdowns; `left_click_drag` drags from start_coordinate to coordinate; and `left_mouse_down` and `left_mouse_up` give fine-grained control.

On the keyboard side, `type` enters text at the cursor and `key` presses a key or combination, and both require text. `hold_key` needs text and a duration.

Of the remaining four, `screenshot` captures the current viewport. `scroll` requires scroll_direction, scroll_amount and coordinate. `zoom` takes a zoomed screenshot of a region given as x1, y1, x2, y2. `wait` requires a duration in seconds, from 0 to 100.